**List Mode in the Common Room prospect skill**

The Common Room plugin is a partner-built plugin in Anthropic's knowledge-work-plugins GitHub repository. It connects Claude to Common Room's MCP server. Its prospect skill usually builds account or contact lists from targeting criteria, but it also has a List Mode for qualifying a list that the seller already has. List Mode applies when the seller pastes or attaches emails, LinkedIn URLs or domains instead of giving search criteria. Event attendees, webinar registrants and inbound domains are the typical cases.

The skill lays out List Mode as six steps, in this order:

1. Read the list.
2. Split the records already known to Common Room from the new ones.
3. Look up the new ones in Prospector, the Common Room data the skill searches for companies and people not yet in the workspace.
4. Score each row's fit.
5. Present the results.
6. Save the rows that the seller approves.

List size changes how the work is paced. With a large list, the skill directs Claude to process it in batches of 25 and to report its progress. A file of 100 webinar registrants would be handled as four batches.

The skill also names one supporting document, `references/prospect-guide.md`. That reference file covers filter types, signal-based sorting, the distinctions between object types, and list-building strategies.